**One of our older services listens to Managed Agents sessions and knows nothing about live previews. A teammate says it will now miss parts of replies. True?**

Your teammate is mistaken. In Claude Managed Agents, live previews are optional early pieces of assistant text, sent as `event_start` and `event_delta` events while the model is generating. They never take the place of the finished message. The buffered `agent.message` event, emitted after the model request completes, is always the authoritative record of what the agent said. A client that skips previews entirely still gets a stream that is complete and correct, so the older service needs no change. The caution runs the other way: a client that does render previews must not treat accumulated preview text as final, because deltas are best effort.